**Q: When an `ant` call fails in my CI job, I'd like just the human-readable message rather than the whole error body. Do I need `jq` for that?**

You don't. The Anthropic CLI has `--transform-error`, which shapes error output the same way `--transform` shapes success output. This request for a nonexistent agent in Claude Managed Agents (beta) extracts only the message:

```sh
ant beta:agents retrieve --agent-id bogus --transform-error error.message -r
```

The path `error.message` selects the field from the error response. Check which stream your job captures, because it depends on the version: from `ant` 2.17.0 the message goes to stderr, and in earlier versions it went to stdout. The request's method, URL and status go to stderr either way.